**What to strike from a podcast tool's feature list**

Before committing to Claude Models on Google Cloud (Google managed), the founder of a podcast show-notes service asks what will be missing. Her plan is to process the back catalog in bulk and to continue any long write-up that gets cut off.

Continuing a cut-off turn is the job of Resumable Messages, which is in beta on that platform: a paused response can carry a resumption token that the next request sends back. Two gaps affect her plan.

- A request inside a Google Cloud batch prediction job receives no resumption token, and it can't send one either.
- Message threads aren't offered on this platform, whether or not Resumable Messages is enabled.

Episodes whose notes may need continuing should therefore run as requests outside batch prediction jobs, and the design should not depend on message threads.